**Q: I'm reviewing MCP integrations for our brokerage team. What exact tool names does the FlitIQ plugin expose to Claude?**

FlitIQ — FMCSA Carrier Intelligence provides seven tools:

- `flitiq_search_carrier`
- `flitiq_get_safety`
- `flitiq_get_insurance`
- `flitiq_get_inspections`
- `flitiq_get_crashes`
- `flitiq_get_authority`
- `flitiq_save_carrier`

Every name starts with the `flitiq_` prefix. One is a search tool, five begin with `flitiq_get_`, and one is a save tool. None of the seven performs a bulk export or lists all carriers, because the plugin is limited to per-carrier lookups. Your team needs a FlitIQ Pro or Team subscription to use the plugin inside Claude.